**Troubleshooting: Claude API requests succeed, but is the user profile ID arriving?**

*Symptom.* Your service sends user profile IDs (the `uprof_` identifiers that attribute traffic to end customers) in the `anthropic-user-profile-id` header, and every call succeeds. You want to know whether attribution is working.

*Why success tells you little.* The response does not echo the ID. A request without one is simply attributed to no end customer.

*Likely causes of a gap.* A code path that you overlooked never sets the ID, or a proxy or gateway strips the header in transit.

*Check 1: probe each path.* Send a request whose ID is deliberately malformed, for example `not-a-profile`, then repeat it with a real ID. The Claude API rejects malformed or unrecognized IDs, which makes the outcome readable:

- A `400` on the first and success on the second means the API reads the ID on that path.
- Success on the first means the API is not reading the ID on that path.

*Check 2: inspect one request.* For Claude API traffic, open the request on the Logs page of the Claude Console. A request that carried an ID displays it under **User profile**. Logs covers Messages API requests from the last 30 days. Batch requests are not listed, nor are those from Claude Code, the Claude Agent SDK, or Claude Managed Agents.

*Check 3: count in your own logs.* Record the ID with each outgoing request and tally the end-customer requests that lacked one. This exposes missed code paths, but it reflects only what you sent, so a header dropped later by a proxy will not show up.